`generate_prompt_with_rag(query)` builds a Retrieval Augmented Generation (RAG) prompt in the Claude Cookbook's Text to SQL guide (September 23, 2024). The Python function searches the guide's vector store of schema columns with `k=10` and `similarity_threshold=0.3`, formats each hit as one line, and hands the joined text to `generate_prompt_with_cot`, the guide's chain-of-thought prompt builder, in place of the full schema.

```python
def generate_prompt_with_rag(query):
    relevant_schema = vectordb.search(query, k=10, similarity_threshold=0.3)
    schema_info = "\n".join(
        [
            f"Table: {item['metadata']['table']}, Column: {item['metadata']['column']}, Type: {item['metadata']['type']}"
            for item in relevant_schema
        ]
    )
    return generate_prompt_with_cot(schema_info, query)
```